**On what grounds can Anthropic use my survey data to run optional features?**

Two legal bases apply: consent and legitimate interests. The Supplemental Anthropic Interviewer Privacy Policy lists a purpose of providing, maintaining, and facilitating optional services and features that enhance platform functionality and user experience. For that purpose Anthropic processes Study Participation Data, the responses, account data, and metadata gathered when you join its research studies, surveys, or interviews. Consent serves as a basis where it is requested at the point of collection. For legitimate interests, Anthropic's explanation is that both it and its users have an interest in expanding product features and delivering additional services that improve how the platform works and feels to use.